**Have the owner set up the MCP server** is the final step of realm setup when Keycloak accepts workload authorization grants from a self-hosted Claude Managed Agents deployment. It can't be dropped, because Keycloak still issues a token to an agent that lacks a role. Nothing stops that token except the audience and scope checks, so the administrator has the MCP server's owner complete the server's setup.